A new scrum master has a sprint planning meeting on Monday and a retro on Friday, and no whiteboard set up for either. The Miro connector lets Claude build new Miro boards from scratch, so he does not have to start from an empty canvas. According to the connector's listing, Claude generates ready-to-run layouts for retros, sprint planning and product strategy. The pieces it can place on those boards are frames, sticky notes, cards, tables, docs and images. He connects Claude to Miro and asks for one board laid out for sprint planning and a second laid out for the retro, describing what each meeting needs to cover. When the product owner later asks for a product strategy board, the same connector handles that layout as well.